**Q: My identity provider puts several audiences in its tokens as a list. How does Anthropic's federation rule decide whether the audience is OK?**

In Workload Identity Federation, which exchanges your provider's JWT for a short-lived Claude API token, the JWT's `aud` claim must contain the federation rule's `audience` value as an exact match. A list is fine: when `aud` is an array, one of its elements has to match the rule's `audience` exactly. A value that is merely similar does not pass. If the exchange at `POST /v1/oauth/token` returns `401` with `Authentication failed`, decode the JWT and compare the `aud` value, or each array element, with the `audience` configured on the rule.